The Flourish Connector for Claude creates a visualization in the user's Flourish account but leaves the last stage to the person. Its Claude marketplace listing states: "You stay in control of the final polish and publishing in Flourish." After the chart is made, the connector gives an edit link, and the finishing touches and the publishing are the user's to handle in Flourish.